Pairing a certificate authority (CA) key on P-384 with a server certificate key on P-256 keeps both keys within the curve rules of a Claude Enterprise MCP tunnel. Moving either key to P-521 would also stay within them. Any curve outside those three doesn't meet the requirement, whether it is on the CA or on a server certificate that you issue, because ECDSA keys must use the named curve P-256, P-384, or P-521.